A consultant named Tomasz inherits a client's project built on the SAP Cloud Application Programming Model, known as CAP. His questions fall into two groups. Some concern what the CDS models contain, and others concern what the documentation for CAP says. He would like a single tool for his AI-assisted work that can look things up in both places.

CDS MCP, a plugin in the Claude marketplace, covers both kinds of lookup. Its listing states the function in one sentence: "Search CDS models and CAP documentation." The plugin is a Model Context Protocol (MCP) server meant for AI-assisted development of CAP projects, and it has those two search targets. For a question about a model, Tomasz uses the plugin to search CDS models. When the question is about CAP itself, he uses the same plugin to search the CAP documentation.